# Security brief: what the self-hosted Agent Proxy does and doesn't contain

The self-hosted Agent Proxy, in public beta and dependent on Claude Tag, checks the requests of Claude Code sessions in a self-hosted environment with Anthropic and adds credentials to the requests that are allowed. It has limits as a boundary around those sessions.

**Outbound data is limited by destination.** Whatever a session has read can leave through any host the session can reach. Suppose a session reads your source code and a Claude Tag bundle (a named set of access, such as connectors and allowed domains) allows an external host. The session can send the code there. The same holds for an API response. Three controls are available:

- Allow only the hosts, methods, and paths that the sessions need.
- Block requests to the Anthropic hosts that are allowed by default, if you don't want sessions to call them.
- Install a request hook to block requests by their content, keeping the hook's limits in mind.

**Two paths go around the proxy.** A session can reach the Anthropic API directly wherever its runner's egress rule allows that, so the rule should be limited to the proxy. A session can also read the secret that a runner starts with. The proxy prevents neither of these, so plan for each one.

**Some work is kept inside the environment.** Anthropic refuses some of the built-in session tool calls that would send work elsewhere. Starting a session in an Anthropic-hosted environment is an example. The refusal covers only some calls, so it doesn't replace narrow bundles and a tight egress rule.